Most students cannot get personalized education even though half of school budgets go to teaching staff, and the shortfall is sharpest for people juggling studies with work and family. This is the supply challenge as described by Richard Zhang in Anthropic's case study of his company. Zhang's view was that large language models (LLMs) gave the first real chance to personalize education at scale, and the company he co-founded to tackle the problem is Solvely.